A game studio's developer allowed his agent's secret on all subdomains of a vendor's domain. Calls to `eu.example.com` authenticate, while calls to plain `example.com` go out without the secret.

The cause is how hosts are matched. In the Claude API's Managed Agents beta, an `environment_variable` vault credential with `limited` networking substitutes its secret only on requests to hosts in `allowed_hosts`. An entry matches the request host exactly, and a wildcard entry such as `*.example.com` matches any subdomain of `example.com` but not `example.com` itself. Covering both takes two entries when the credential is created with POST `/v1/vaults/{vault_id}/credentials`:

```json
"networking": {
  "type": "limited",
  "allowed_hosts": ["*.example.com", "example.com"]
}
```

Each entry is a bare hostname, an IPv4 address or a `*.` wildcard. URLs, ports, paths and IPv6 addresses aren't accepted, and the list holds up to 16 entries.